The owner of a spreadsheet-formula helper on the Claude API sees a speed suggestion marked as leaving the bill unchanged. He reads that as "no downside" and reaches for the merge button.

In `/claude-api latency-optimize`, the phrase "adds no cost" describes dollars and nothing else. It says that the change does not raise spending, and it makes no claim about the formulas that users receive. No change is treated as free, safe or unable to change answers until the project's eval, the test that scores answer quality, says so.

The suggestion therefore goes through the same checks as one that costs money: the eval must show that formula quality held, and a measurement must show that the wait fell on this helper's workload. With no eval available, it stays a proposal and its timing is marked "quality not checked".